**Redlines that matched or beat an existing model**

In a blind review, one customer's lawyers judged a newer model's redlines (its proposed markup of documents) to be as good as or better than those of the model the customer was then using, every time. That newer model was Claude Fable 5. The claim is the customer's own, and it appears as a quotation on Anthropic's Claude for legal teams page.